A freelance web designer has seen sales tools with long ladders of labels for each prospect. She asks how many her own tracker needs.

In the lightweight CRM described by the crm-autopilot skill in Anthropic's Small Business plugin, which Claude builds for owners who have no CRM, the Stage column on the Deals tab is kept to four values: New, Quoted, Won and Lost. The skill's rule is "Four stages, not eight." It gives two reasons. Owners without a CRM do not need a pipeline taxonomy, meaning a detailed scheme for classifying deals; they need to know what to do next. More stages also means more records sitting in the wrong one.